State licenses in nCino Mortgage are handled from Claude for both individual loan officers and organizations. On the loan officer side, the tools are `ncino_mortgage_create_loan_officer_state_license`, `ncino_mortgage_get_loan_officer_state_license` and `ncino_mortgage_list_loan_officer_state_licenses`, the last of which ends in the plural. On the organization side, they are `ncino_mortgage_create_organization_state_license` and `ncino_mortgage_get_organization_state_license`. The plugin providing these tools is nCino Mortgage Admin MCP, listed in the Claude marketplace.